**Porting a single-agent app job by job**

Four jobs need new homes when a one-agent Python app moves from the OpenAI Agents SDK to the Claude Agent SDK. Declaring a custom tool shifts from `@function_tool` to `@tool`. Configuring the agent, previously done with `Agent`, is handled by `ClaudeAgentOptions`. Validating input and output no longer uses `@input_guardrail` or `@output_guardrail`; ordinary checks placed before and after the run do it. Executing the agent, formerly `Runner.run`, goes through `ClaudeSDKClient`. These pairings were worked out against `openai-agents` 0.9.3, a pre-1.0 release whose signatures should be rechecked after any version bump.